Phase 2 (Expansion) of a Claude rollout turns pilot proof points into department-level adoption, and the skill flywheel, where personal expertise becomes organizational capability, starts here. Admins open access to the next wave of departments and onboard their champions, clear the next tier of connectors through security, and revisit governance posture with pilot evidence; most organizations loosen it at this point. They stand up self-service resources and a tiered support path (champion → program team → Anthropic) and watch spend patterns. Champions run a skills workshop, promote the best team-built skills into the department plugin, and share wins across departments.